Before any preview text arrives, a Claude Managed Agents client is told which event is coming: its type, such as `agent.message`, and its ID, such as `sevt_01abc...`. This announcement is part of event deltas (beta) and appears for event types the connection requested through `event_deltas[]`. The two values sit under `event.type` and `event.id` in an event whose own type is `event_start`:

```json
{"type": "event_start", "event": {"type": "agent.message", "id": "sevt_01abc..."}}
```